Every so often a bike-share rebalancing tool prints a blank line where the station counts should be. Its Go code prints `b.Content.Stdout` from each `BashCodeExecutionToolResultBlock` without looking at anything else, so failed runs pass unnoticed.

In the Anthropic Go SDK, this block is what `CodeExecutionTool20260521Param` (non-beta, on `client.Messages.New`) returns, and its `b.Content` is a union. Check `b.Content.Type` first. The value `"bash_code_execution_result"` marks a normal result, with output in `b.Content.Stdout`, the exit code in `b.Content.ReturnCode`, and generated files in `b.Content.Content`. Every other type means an error, and the detail is in `b.Content.ErrorCode`.

```go
var fileIDs []string
for _, block := range response.Content {
    switch b := block.AsAny().(type) {
    case anthropic.BashCodeExecutionToolResultBlock:
        if b.Content.Type == "bash_code_execution_result" {
            fmt.Println("stdout:", b.Content.Stdout, "exit:", b.Content.ReturnCode)
            for _, output := range b.Content.Content {
                fileIDs = append(fileIDs, output.FileID)
            }
        } else {
            fmt.Println("error:", b.Content.ErrorCode)
        }
    }
}
```